`response.StopDetails` is populated in the Anthropic C# SDK when a Claude API response finishes with `StopReason` equal to `"refusal"`. It is structured data with two readable members: `Category`, the category of the refusal, and `Explanation`, an explanation of it. Nothing further happens to the request by default. Refusal fallbacks, which have another model serve a declined request, are opt-in, and without them the refused request stops.

```csharp
if (response.StopReason == "refusal" && response.StopDetails is { } details)
{
    Console.WriteLine($"Category: {details.Category?.Raw()}");
    Console.WriteLine($"Explanation: {details.Explanation}");
}
```